**Q: Since the CMS files are public downloads, I don't need a CPT license to run the anthropics/healthcare fraud-detection skill, do I?**

A: You do. CPT® codes and descriptions are copyright of the American Medical Association (AMA), and CPT is its registered trademark. Using CPT in the fraud-detection skill requires a valid AMA CPT license, which payers processing claims typically hold. The NCCI, PFS and MCD datasets that the skill ingests carry the AMA's standard license notice, visible in the header of any fetched NCCI file. The tool does not redistribute CPT content; it reads the files that you fetch under your own license.